At a mid-sized manufacturer, a controller reviewing the AI spending line can't tell whom to ask about it. The technology department says finance approves the money, and finance says technology runs the tools. She wonders whether other companies are arranged the same way.

Many are, according to Accenture. Its September 2026 Tokenomics research found that 42% of organizations relied on shared IT and finance accountability, with no single owner responsible for AI costs and outcomes. Anthropic cited this finding in its September 14, 2026 article "Deploying AI from pilot to production", which introduces a guide written with Accenture on moving AI programs into production. The 42% figure describes the arrangement the controller is seeing: two departments share accountability, and no one person answers for both what the AI costs and what it delivers.